**Q: Did the Claude Science desktop app have its own separate login?**

No. You signed in to the Claude Science desktop app with your Claude account after opening the app on your computer. Anyone who had used the app before was meant to sign in with the same Claude account they had used previously.

Keep in mind that the standalone app has closed, and Claude Science is now in Claude. Access ended on December 16, 2026 (January 8, 2027 for Enterprise), so those sign-in steps describe the old app. Work saved in it isn't deleted when access ends, and it can be added to Claude at claude.ai/move-claude-science.